Some HIPAA-enabled Claude Enterprise organizations have a Business Associate Agreement (BAA) with Anthropic that covers chat but leaves out Cowork (local mode), Cowork in the cloud, Claude Code cloud sessions, cloud scheduled tasks, and Remote Control. For them, Claude Code (local mode) is uncovered too, except where zero data retention (ZDR) for Claude Code is in place, and unified Claude (chat and Cowork combined) cannot be used. This arrangement is the chat-only configuration. An organization that has enabled HIPAA has either this one, the Claude Code and Cowork (local mode) configuration, or the unified configuration.